The Datadog connector for Claude has four notebook tools: `get_datadog_notebook`, `search_datadog_notebooks`, `create_datadog_notebook` and `edit_datadog_notebook`. They account for four of the 24 tools shown on the connector's Claude marketplace listing. That listing describes an integration for analyzing, investigating and acting on Datadog telemetry directly from Claude using natural language.